"Which function did this?" is the question a developer of a board-game rules referee on Claude Fable 5.1 keeps asking of a failing response. Her app alters old turns somewhere, and the Claude API's preserved-thinking check rejects or drops the reasoning that follows. The API reports through `input_transformations`, an optional diagnosis header and the 400 text, and none of these identifies a line in her code.

Three steps close the gap. The `anthropic-thinking-prefix-mismatch` header, when present, carries `pattern` and `changed_validated`, which indicate where in the request to look; it is unpublished, so she treats it as a hint only. Next, `prefix_diff.py` compares a pair of consecutive requests and shows what differs at that spot. Last, a scan of her codebase finds the code responsible for writing that change.